A reader who wants to know how Anthropic's privacy-preserving usage analysis system is built, or how its privacy was evaluated, can find detailed information in one publication. The same publication covers the separate version of the system that helps improve Anthropic's safety systems. The system is Clio, and the place to look is Anthropic's research paper about it.